Ten days separated two releases for teams that wanted an agent's tools to execute outside Anthropic's infrastructure. The first, on May 19, 2026, gave Claude Managed Agents an alternative location for tool execution. The second, on May 29, 2026, extended that same option to Claude Platform on AWS, where developers reach the Claude API through native AWS endpoints. The feature behind both dates is called self-hosted sandboxes, and it is the name to look for when deciding where a managed agent's tools should run.